**Which cost a skill reads first from NetSuite**

One notion of cost can sit in several different fields of a customised NetSuite account, so a plant's mapping has to be written down along with a read order. Standard cost comes first, usually in `standardcost`, and it applies only when Standard Costing is on. Average cost, normally `averagecost`, is second. Third is the last purchase price in `lastpurchaseprice`. The field named `cost` usually holds the purchase price and is read fourth. Recording this mapping and order is a job of the `onboarding` skill in the Claude for Manufacturing plugin.